A reliability technician spots a logged stoppage that finishes four minutes before it begins yet claims nearly an hour of lost time. He asks how it will affect the totals. For the daily-production-report skill in the Claude for Manufacturing plugin, a row that ends before it starts, or whose duration disagrees with its own start and end, has no trustworthy minutes.

The consolidated dataset flags such rows `end_before_start` or `duration_mismatch`; when the export is read raw, the skill says to test for this in code. The minutes are held out of every total and out of the minutes ranking, but the row still counts as an event. The exclusion is stated beside the ranking, as in the skill's example: "DOOSAN-PUMA-07, 4 Aug: ends 14:01 after starting 14:05, 56 minutes stated, not counted." Claude is told never to pick a figure for it.